With `updated_at[gte]` set, a list request to Anthropic's Safety Cases API (in beta, within the Compliance API) returns the Safety Cases that opened, closed, or got a Safety Notice since the given time. A Safety Notice is a message from Anthropic about cases or the organization. Don't filter Safety Cases on `created_at` instead. That filter can miss a new case, and it misses any case that closes or gets a Safety Notice after you first read it.